A developer who packs many comments into one moderation request to the Claude API wants each comment examined, and wants the number of reported violations to follow the content instead of a quota. Anthropic's batch content moderation prompt puts both wishes in writing for Claude. On the count, it says "Select any number of violations that reasonably apply." On examining the whole batch, the wording is "Remember to analyze every message for a violation."